**Forcing approval for a tool that a wildcard already allows (TypeScript Agent SDK)**

Suppose `allowedTools: ["mcp__records__*"]` pre-approves a whole in-process MCP server, yet deletions should still be checked. Marking that one tool `always_ask` routes Claude's calls to `canUseTool` or the `permissionPromptToolName` tool despite the wildcard:

```typescript
mcpServers: {
  records: {
    ...records,
    tools: [{ name: "delete_record", permission_policy: "always_ask" as const }]
  }
},
allowedTools: ["mcp__records__*"]
```

Some calls are settled earlier. A loaded plugin's mod may approve one, `dontAsk` mode rejects any call no mod approved, and the `auto`, `plan` and `bypassPermissions` modes may approve it ahead of the callback. Minimum versions are Agent SDK v0.3.301 and Claude Code v2.1.301.